**`.fromEnv()` in an `AnthropicOkHttpClient.builder()` chain**

`.fromEnv()` is the condition for an Anthropic Java SDK client to read the OpenTelemetry environment variables. A client whose construction leaves it out does not read them. It appears in two forms, a static shortcut and a step in the builder chain, and the builder form leaves room for further calls such as `openTelemetry(...)`.

```java
var client = AnthropicOkHttpClient.fromEnv();
var builtClient = AnthropicOkHttpClient.builder().fromEnv().build();
```